A stderr line starting with `[workflow] fanning out` marks the middle of a typical run of Claude's Python multiagent example, which uses `claude-opus-5-6`. Before that line, expect the model to have looked around with a handful of bash commands. The line itself appears because the model called the Workflow tool on its own initiative. Afterward, the subagents' reports get merged into a single reply. This scout, dispatch and synthesize sequence is what a substantive request should produce while orchestration mode, the example's session-level switch, is on.